`EnvironmentWorker(...)` in the Python SDK takes memory options as keyword arguments for self-hosted Claude Managed Agents (beta). This worker syncs at most every 10 seconds and only logs deletions. It reads `ANTHROPIC_ENVIRONMENT_KEY` and `ANTHROPIC_ENVIRONMENT_ID`, runs as an asyncio task, and cancels on `SIGINT` or `SIGTERM`. Create `/workspace` before starting it.

```python
import asyncio
import contextlib
import os
import signal
from anthropic import AsyncAnthropic
from anthropic.lib.environments import EnvironmentWorker


async def main() -> None:
    environment_key = os.environ["ANTHROPIC_ENVIRONMENT_KEY"]
    environment_id = os.environ["ANTHROPIC_ENVIRONMENT_ID"]
    async with AsyncAnthropic(auth_token=environment_key) as client:
        worker = EnvironmentWorker(
            client,
            environment_id=environment_id,
            environment_key=environment_key,
            workdir="/workspace",
            memory_sync_interval=10,  # seconds
            memory_sync_deletions="log_only",
        )
        task = asyncio.create_task(worker.run())
        loop = asyncio.get_running_loop()
        for signum in (signal.SIGINT, signal.SIGTERM):
            loop.add_signal_handler(signum, task.cancel)
        with contextlib.suppress(asyncio.CancelledError):
            await task


asyncio.run(main())
```